**Can I bump the model through the SDK if the agent lives in an `ant apply` file?**

*We keep our Claude Managed Agents definitions in files and roll them out with `ant apply`. For a quick model upgrade I was going to fire off an update call from a script and fix the file later. Any harm?*

Yes: your next `ant apply` will refuse to run. For a Claude Managed Agents (beta) agent managed with `ant apply`, that's the result of updating the agent by any other route, a script included.

Make the change in the agent's file. Write `model` as an object containing the new model's ID and each setting you want, such as `effort`, `inference_geo`, or `speed`, then apply it. List every setting you mean to keep, since moving to a new model replaces the whole `model` value.